**Question:** Building a tutoring app on the Claude API. A student returns on Thursday in a brand-new conversation, and I'd like Claude to look up what it noted on Monday. Which feature fits?

**Answer:** Look at the memory tool. Anthropic released it in beta on September 29, 2025, and it enabled Claude to store information and consult it across conversations. That matches your case: Claude saves notes during Monday's session and refers back to them on Thursday. As of February 17, 2026, the memory tool no longer required a beta header. Don't confuse it with context editing, which entered beta on the same September date. Context editing manages the context of a conversation automatically, starting with clearing older tool results and calls, while the memory tool is the one that carries information between conversations.